**Do organization plugins have versions I can work with in the Anthropic Python SDK, or is `update` all there is?**

Versions are their own sub-resource, `client.organization.plugins.versions`. A new one is made with `create(plugin_id, **params)`, which sends POST /v1/organizations/plugins/{plugin_id}/versions and returns a `PluginVersion`. Reading them looks like this:

```python
versions = client.organization.plugins.versions.list(plugin_id)
one = client.organization.plugins.versions.retrieve(version, plugin_id=plugin_id)
```

`list(plugin_id, **params)` is a GET on /v1/organizations/plugins/{plugin_id}/versions that returns the cursor-paginated `SyncPageCursor[PluginVersion]`. `retrieve(version, *, plugin_id, **params)` is a GET on /v1/organizations/plugins/{plugin_id}/versions/{version} that returns a `PluginVersion`. Mind the argument order: `create` and `list` start with `plugin_id`, while `retrieve` starts with `version` and accepts `plugin_id` only as a keyword.